Answered, managed, or drew a line: these are the three results that a learner weighs when checking how their personal AI use policy handled the concern they named. The same reflection asks which parts of their stance shifted and which held. In "Putting It All Together", a lesson of Claude Academy's AI Fluency for Creative Work course, both comparisons are made by looking back at the Starting Position Snapshot.